A release manager for a Mac video-coaching app is about to ship a new version. The code that embeds Zoom meetings was written months ago, and he wonders whether the class and method names it uses still match the current library.

The Meeting SDK macOS runbook in the Zoom plugin, a partner-built Claude plugin in `anthropics/knowledge-work-plugins`, warns that SDK and API names can drift by version. It says to validate the current names against the docs or raw docs before release.

The runbook lists where to check. The official docs are at `https://developers.zoom.us/docs/meeting-sdk/macos/` and `https://marketplacefront.zoom.us/sdk/meeting/macos/annotated.html`. The raw docs it names in the repo are under `raw-docs/developers.zoom.us/docs/meeting-sdk/macos/` and `raw-docs/marketplacefront.zoom.us/sdk/meeting-sdk/macos/`. He compares his code's names against these before he ships.